Kenji manages search advertising for an importer of kitchen knives. The company runs campaigns on Google, Bing and Yahoo! JAPAN, and he wants to know which of them he can edit from Claude and which he can read about there.

According to its Claude marketplace listing, the Windsor.ai for Search Ads plugin names two platforms for its edits: Google Ads and Microsoft Ads (Bing Ads). On those it can add and remove keywords and negative keywords, and set budgets, bids and bidding strategies. A negative keyword is a term for which an ad should not show. The plugin's reporting reaches one platform further and also covers Yahoo! JAPAN Ads. For keyword, budget and bid changes, Kenji should therefore look to his Google and Microsoft accounts, while his Yahoo! JAPAN account appears in the reports next to them.